# Immersive experiences in the Zoom plugin for Claude

The Zoom plugin lives in the `partner-built` folder of Anthropic's knowledge-work-plugins repository on GitHub. It is a Claude plugin for planning, building and debugging Zoom integrations. One of its use-case guides, stored at `skills/general/use-cases/immersive-experiences.md` and titled "Immersive Experiences", covers custom video layouts that replace the standard Zoom gallery view.

The tool behind these layouts is the Zoom Layers API. As the guide describes it, the Layers API lets an app take over the meeting's video display and arrange it in a layout of its own. Podcast formats, talk shows, classrooms, game shows and branded meeting experiences are the examples it names.

The plugin organizes its material into skills, and the guide lists two as needed for this kind of build. The primary one is `zoom-apps-sdk`, which covers the Layers API. The second is `oauth`, which handles authentication. In the guide's skill chain, `zoom-apps-sdk` leads to `oauth` for authorization, and `zoom-rest-api` is an optional addition for meeting management.

One condition shapes the whole design. Every participant must be in immersive mode, and every participant must be rendering the same layout. Layout changes are typically controlled by the host, who broadcasts them through the developer's own backend. The guide names Socket.io and WebSocket for that channel. A developer planning an immersive Zoom app is therefore planning two pieces: the drawing code that uses the Layers API, and a backend that carries the host's changes to everyone else.